For creating, managing and authoring GitBook documentation sites from start to finish with Claude, the Claude Marketplace offers a plugin that works over three routes: the GitBook MCP, GitBook's REST API and Git Sync. OpenAPI reference documentation and integrations fall within its reach as well. The plugin is named GitBook, and its listing, found at claude.com/marketplace/plugins/gitbook, calls it a comprehensive skill for GitBook documentation.